In a fitness-coaching backend, one function copies each attribute of Claude's reply into a plain dictionary by hand, and a second one turns that dictionary into text for a job queue. The maintainer would like to delete both.

Responses in the Anthropic Python SDK are Pydantic models, and they come with two helper methods for serialization. `message.to_dict()` returns a Python dictionary, and `message.to_json()` returns a JSON string.

```python
from anthropic import Anthropic

client = Anthropic()
message = client.messages.create(
    max_tokens=1024,
    messages=[{"role": "user", "content": "Plan a 20-minute warm-up"}],
    model="claude-opus-5-6",
)

data = message.to_dict()      # dictionary
json_str = message.to_json()  # JSON string
```

The dictionary replaces the first hand-written function wherever Python code needs keys and values. The JSON string replaces the second and goes straight onto the queue.